The `weather` and `news` mock tools in the Claude Cookbook's "Extended thinking with tool use" notebook each have a fallback value for inputs that they hold no data on. For an unknown city, `weather` returns an error object naming the location. For an unmatched topic, `news` returns a placeholder headline. Either way, Claude Sonnet 5.5 still receives a tool result through the Claude API.

```python
# weather(location); weather_data maps cities to conditions
return weather_data.get(location, {"error": f"No weather data available for {location}"})

# news(topic), when no category matches
return {"headlines": ["No news available for this topic"]}
```